# The shape of an Office agent trace

When an organization points Office agents at a custom OpenTelemetry collector, available to Claude Enterprise organizations and to direct-provider deployments on Amazon Bedrock, Google Vertex AI or a gateway, every user turn becomes a trace. A trace is a parent/child tree of spans, and one turn uses up to five span types. Anthropic's schema tags some attributes as [content]. These hold user-generated data, such as prompt text or a document URL, and together they make up the audit payload.

At the top of the tree sits `agent.query`. Exactly one is emitted per user turn, its SpanKind is INTERNAL, and it records session identity, document context and MCP server status (the MCP attributes appear only for Claude account sign-ins).

Beneath it are `agent.stream` spans, one for each API call to Claude, with SpanKind CLIENT. A stream span describes the request through `model`, `max_tokens` and `agent.message_count`, the number of messages in the conversation when the stream started. It describes the result through the billed `input_tokens` and `output_tokens`, the cache counters `cache_read_tokens` and `cache_creation_tokens` (omitted when the provider's response lacks them), and `stop_reason`, with values such as end_turn, tool_use or max_tokens. Its `request_id` is the Anthropic API request-id header, useful for support correlation.

Some fields are common to every span, whatever its type. Three are resource attributes:

| Attribute | Value |
| --- | --- |
| `service.name` | always `office-agent` |
| `service.version` | always `1.0.0` |
| `git.sha` | build commit identifier |

Two more are labels that identify where the span came from. `agent.surface` is `sheet` for Excel, `doc` for Word, `slide` for PowerPoint or `mail` for Outlook. `agent.vendor` is `m`, for Microsoft. These two labels are intended as the primary dimensions for filters and dashboards.